Two tools can present the same name and the same `tool_info.type` to an Inference hooks server at a Claude Enterprise organization, so neither value by itself justifies an allow verdict. Blocking has the opposite weakness: requiring several matches lets a call slip past as soon as one value is absent or different, so a single match should be enough to deny. For confirmation of a tool server's address, look in `tool_info` for `origin` together with `verified_origin` set to `true`.